**Log message: `Ctrl+J in the chat input still inserts a newline`**

`Ctrl+J in the chat input still inserts a newline` is a message in the log of the Claude Code VS Code extension. It names the problem to fix when `Ctrl+J` keeps adding a line even though the key was unbound in `keybindings.json`. Open the log with the **Claude Code: Show Logs** command, look for this text, and correct what the message names. Unbinding `Ctrl+J` requires extension version 2.1.309 or later.